**Q: I'm a designer poking around Anthropic's long-horizon coding agent demo, and I'm curious how you'd even tell an AI agent what "looks good" means. What visual standards does the Canopy spec set?**

The Canopy build plan, in the archived anthropics/riv2025-long-horizon-coding-agent-demo repository built for AWS re:Invent 2025, turns visual quality into a checklist. The forest canopy color palette has to be applied consistently. Spacing follows an 8px grid, and animations must run smoothly at 60fps. Every interactive element needs a visible focus state.

Dark mode gets its own line: the dark theme must be fully polished, "not an afterthought." The rest of the list asks for a clear, readable typography hierarchy, no visual bugs or alignment issues, and a responsive layout that works on different screen sizes.